Every protocol deviation must be addressed in the study source documents and reported both to the NIH Institute or Center (IC) Program Official and to the Data Coordinating Center or sponsor. The site investigator carries the duty of continuous vigilance in finding and reporting deviations. No fixed deadline is given: authors fill in how many working days are allowed after the deviation is identified, or after the scheduled protocol-required activity. This wording is the example text under 10.1.10 in the protocol template of the clinical-trial-protocol skill in Anthropic's anthropics/healthcare repository.